**Q: I assumed the email-agent demo has to search the mailbox each time it stars or archives a message. So why bother storing a UID per email?**

Storing the UID is what removes that search. In the email-agent demo of anthropics/claude-agent-sdk-demos, the `add-imap-uid.sql` migration adds an `imap_uid` column to the `emails` table to hold each message's IMAP server UID. Its purpose is to enable direct IMAP operations, namely star, archive and mark as read, without searching for the message.

One limit applies. The column has a value only for emails synced after the migration ran. Emails that were already in `database/emails.db` have `NULL` for `imap_uid`, so there is no stored UID for them. An index on the column also improves lookup performance for IMAP operations.